**Decision guide: planning a Zoom Video SDK application on Linux**

Four questions shape a Linux project, and the `video-sdk/linux` skill in the partner-built Zoom plugin (anthropics/knowledge-work-plugins) supplies an answer to each.

**Does the design rely on the Canvas API?** If so, it will not carry over to Linux. The skill states that the Canvas API exists in the Windows and macOS SDKs but not in the Linux one. Plan around the Raw Data Pipe instead, since its raw YUV420 video frames are the only rendering option on Linux.

**Which UI framework should display the application?** The Linux choices are Qt, GTK, SDL2 and OpenGL. The skill recommends Qt integration and lists GTK integration as supported. Win32/WinForms/WPF and Cocoa belong to the Windows/Mac side of its comparison.

**Is the target machine eligible?** Check it against these requirements:

- operating system: Ubuntu 20.04+, Debian 11+ or compatible
- architecture: x64 (recommended) or ARM64
- compiler: GCC 9+ or Clang 10+
- CMake: 3.14 or later

One warning accompanies the list. Qt5 comes bundled with the SDK, and system Qt5 should not be installed.

**Is the needed feature available on Linux?** The skill gives a full-support rating to eight features: session management, raw audio in PCM form, virtual camera/mic, cloud recording, live streaming, live transcription, the command channel and chat. A project that combines, for example, chat with live transcription draws only on features with that rating, while any video it shows still has to come through raw YUV420 frames.